**Sizing a budget for a research agent. Searches and page fetches both cost per call, right?**

Only searches do. In a Claude Managed Agents session (beta), each web search adds to the list cost, the running total at public list rates that a session budget is compared against. The rate is $10 USD per 1,000 searches, and the `session.usage` event counts them in `server_tool_use.web_search_requests`.

Web fetch requests carry no per-request charge and aren't metered. The neighboring counter, `server_tool_use.web_fetch_requests`, therefore reads `0`, so it can't tell you how many pages the agent fetched. When you size the cap, plan for the three priced items: model tokens at each served model's list price, web searches, and session running time at $0.08 USD per hour.